Maximum granularity is the reason the Claude Messages API streams tool arguments as pieces of JSON text. A piece may stop in the middle of a value, so one approach is to gather all pieces for a `tool_use` block and parse them after its `content_block_stop` event, which isn't always sent, since a block can stay open. The final `input` is always an object. The pieces are `input_json_delta` deltas, with the string in `partial_json`.